**The GitHub App installation behind Claude Tag repository access**

The GitHub App installation has its own repository selection, and that selection sits upstream of the repository grant made in Claude. Check it when Claude Tag, working in Slack, reports that a repository isn't available, isn't configured, or returned a 403. Go to `claude.ai/admin-settings/source-control` and find the organization that owns the repository in the **GitHub** section, where it should show **Connected**. This installation is the github.com one and doesn't cover GitHub Enterprise Server repositories.